**What's the exact format of `allowWrite` for the Claude Code sandbox, and which file does it go in?**

`sandbox.filesystem.allowWrite` takes an array of path strings. Paths follow the sandbox prefixes: `/` is absolute, `~/` is your home directory, and `./` or no prefix is relative to the project root in project settings or to `~/.claude` in user settings. User, project, local, and managed settings files all accept it, though project and local settings have limits. It's unset by default, which leaves the default write access.

This `settings.json` lets a build write under `/tmp/build` and lets `kubectl` update your kubeconfig:

```json
{
  "sandbox": {
    "filesystem": {
      "allowWrite": ["/tmp/build", "~/.kube"]
    }
  }
}
```

On Linux and WSL2, create each path first.